A Python developer building an insurance chatbot on the Claude API has pasted policy details, business hours and sample dialogues into the system prompt, reasoning that instructions belong apart from the user conversation.

The recommended layout is different. Claude works best with the bulk of its prompt content inside the first `User` turn, and role prompting, which tells Claude who it is, is the only exception. The system prompt can shrink to a short role string in `config.py`:

```python
IDENTITY = """You are Eva, a friendly and knowledgeable AI assistant for Acme Insurance
Company. Your role is to warmly welcome customers and provide information on
Acme's insurance offerings, which include car insurance and electric car
insurance. You can also help customers get quotes for their insurance needs."""
```

The policy details, hours and sample dialogues move to the first `User` turn.